Long Claude Code sessions get condensed partway through, and a developer at a mobile-app studio hopes to harvest the condensed history as a ready-made progress note. In some transcripts it isn't there.

After a client rewrites its history mid-session, as with context compaction, the Compliance API local session transcript (Claude Enterprise only) inserts a `synthetic_marker` message, a record generated by the endpoint. It normally continues with the new content the client sent.

One combination changes that: the organization has a finite retention period and the new content includes assistant messages. The transcript then withholds that content up to and including its last assistant message, and a second marker notes this. Only the user messages after that point appear, followed by the rest of the session.

The note builder should check for the second marker and fall back to the later messages.